**Our research bot on Claude Opus 5.6 piles up both web search results and reasoning from earlier turns. Could someone post working Python that trims the two at once?**

Use the beta Messages client in the Anthropic Python SDK with context editing, the Claude API feature that clears older conversation content on the server:

```python
client = anthropic.Anthropic()

response = client.beta.messages.create(
    model="claude-opus-5-6",
    max_tokens=16000,
    messages=[{"role": "user", "content": "Summarize recent battery research."}],
    tools=[{"type": "web_search_20250305", "name": "web_search", "max_uses": 5}],
    betas=["context-management-2025-06-27"],
    context_management={
        "edits": [
            {
                "type": "clear_thinking_20251015",
                "keep": {"type": "thinking_turns", "value": 2},
            },
            {
                "type": "clear_tool_uses_20250919",
                "trigger": {"type": "input_tokens", "value": 50000},
                "keep": {"type": "tool_uses", "value": 5},
            },
        ]
    },
)
```

The first edit lets the last 2 assistant turns, counting the one in progress, keep their thinking blocks. The second begins clearing tool results once the prompt exceeds 50,000 input tokens and retains the 5 most recent tool use/result pairs. Leave the thinking strategy at the top of `edits`, because it must be listed first when strategies are combined.